Two teams at a retailer are arguing over where Claude Cowork activity should land. Security works in Splunk, the reliability engineers chart everything in Datadog, and one engineer has proposed a nightly script that copies records from one to the other.

No script is needed. OpenTelemetry (OTel) monitoring for Claude Cowork, on Team and Enterprise plans, produces output that any standard OTel collector accepts, and the collector can be configured to route events to several destinations at once. An admin enters the collector URL as the OTLP endpoint in **Organization settings > Cowork**, and the retailer sets up its collector to forward to both tools. Common destinations are SIEM platforms such as Splunk and Cribl, log aggregation systems such as Elasticsearch and Loki, columnar stores such as ClickHouse, and observability platforms such as Honeycomb and Datadog.